# External key configs in the Claude API

The Claude API lets a caller read back the external key configs that belong to its organization. The operation is called List External Keys, and it is a `GET` request to `/v1/organizations/external_keys`. Its scope is the organization of whoever makes the call.

Results are sorted by creation time, and the most recently created config comes first. The response body is an object with two fields. The first, `data`, is an array of `ExternalKey` objects. The second, `next_page`, is either a string or null, and it is the cursor used to fetch more results.

This example entry from `data` shows an AWS key:

```json
{
  "id": "ekey_01SDCCSbTxrXDpWc1phhtcfK",
  "attachment": {
    "type": "attached"
  },
  "created_at": "2024-10-30T23:58:27.427722Z",
  "display_name": "prod-us-key",
  "geo": "us",
  "provider_config": {
    "kms_arn": "arn:aws:kms:us-east-1:111122223333:key/abcd1234-5678-90ab-cdef-000011112222",
    "type": "aws",
    "region": "us-east-1",
    "role_arn": "arn:aws:iam::111122223333:role/anthropic-cmek"
  },
  "type": "external_key",
  "updated_at": "2024-10-30T23:58:27.427722Z",
  "user_profile_id": "uprof_01SDCCSbTxrXDpWc1phhtcfK"
}
```

Nine top-level fields appear in this example: `id`, `attachment`, `created_at`, `display_name`, `geo`, `provider_config`, `type`, `updated_at` and `user_profile_id`. The field name `type` occurs at three levels, so it helps to keep them apart. The outer `type` is `"external_key"`, the one inside `attachment` is `"attached"`, and the one inside `provider_config` is `"aws"`.

For this AWS key, `provider_config` carries three more values. `kms_arn` is the ARN (Amazon Resource Name) of an AWS KMS key, `region` is `"us-east-1"`, and `role_arn` is the ARN of an IAM role.